Halfway through a long session, a translation agent starts reading an altered glossary. An earlier `bash` command overwrote the file in the sandbox. The developer waits, expecting the original to come back because the glossary was attached as not writable, but it doesn't.

The glossary is a memory store attached with `read_only` access to a self-hosted sandbox in Claude Managed Agents (beta). The worker, the process serving the session, keeps a local copy under `/mnt/memory/` and doesn't restore a changed file on its own. Later tool calls read the modified file for as long as the worker serves that session. The edit is not uploaded to the store.

If the file gets a new version in the store during that time, the worker's next sync overwrites the local file with that version. To avoid such edits, disable `bash` and omit custom tools or MCP servers that write to the sandbox's filesystem.